**Predict the response: one Claude Tag API call, four questions**

The Claude Tag API (beta, for Claude Enterprise organizations only) stores settings for Claude Tag, which is Claude as a teammate in Slack. Read this Python call, which targets a channel that has never been set up, and predict what comes back.

```python
import anthropic

client = anthropic.Anthropic()

channel = client.beta.organization.claude_tag.slack_channels.create(
    slack={"workspace_id": "T01ABCD2EFG", "channel_id": "C05HJKL6MNP"},
    settings={"instructions": "Link to the ticket in every reply."},
)
```

The `channel_id` was copied from the channel's details in Slack. The workspace already stores the instructions "Keep answers brief."

**Which settings have values?** Only `instructions` does. The returned channel shows `enabled`, `model`, `environment_id`, `guest_policy` and `reply_mode` as `null`, both in `settings` and in `sources`.

**Does "Keep answers brief." appear in `settings`?** It doesn't, because `settings` holds what the channel stores and leaves out what it inherits. The `sources` object names the level behind each stored value, so `sources.instructions` lists the channel itself with `"type": "slack_channel"`. The workspace's text still counts, since a channel's instructions add to its workspace's.

**Is Claude on in this channel?** The response can't settle that. With `enabled` at `null`, the channel inherits the answer, and you confirm it by reading what applies in the channel. A channel is also able to turn Claude on while its workspace keeps Claude off, but this call didn't set `enabled`.

**What happens on a second call with new instructions?** The channel is set up by then, so the request replaces the instructions and keeps every setting that you didn't send.